Privilege posture A, "All sources cleared", is one of three options at the privilege gate of the `/chronology` skill in Anthropic's claude-for-legal repository (litigation-legal plugin). Choosing it means the user has already screened the documents for privilege. Claude is then told to extract events without attaching privilege flags. The resulting chronology is in a discovery-ready posture, though the skill still has it marked as work product.